**Five to eight systems, and exports that stop without an error**

Five to eight separately purchased systems, each with its own identifier for the same physical item, make joins between plant datasets fail all the time, and each failure resembles missing data. Scheduled file exports add a second hazard: when one stops, nothing errors, the folder simply stops getting newer, and downstream numbers keep being reported as today's. Anthropic's Claude for Manufacturing plugin cites these two conditions, in its shared file `absent-is-not-zero.md`, to explain why data holes hurt manufacturing more than most fields.